**How to Get from Installation to a First Query with MongoDB (Self-Managed MCP)**

MongoDB (Self-Managed MCP) is a Claude marketplace plugin that works through a self-managed MongoDB MCP Server. The steps below arrange its features in the order a new user is likely to meet them.

**Step 1. Confirm the deployment type.** The plugin's listing says that it connects to any MongoDB deployment and names Atlas clusters, Enterprise Advanced, Community, and a local dev container via Atlas CLI.

**Step 2. Have the connection string ready.** The plugin connects using the user's own connection string for that deployment.

**Step 3. Add the plugin.** Its page is claude.com/marketplace/plugins/mongodb-self-managed-mcp, which carries an "Add to Claude" link.

**Step 4. Finish configuring the server.** The plugin includes a skill called mongodb-mcp-setup, which guides users through configuring key MongoDB MCP server options. One case its description names is a user who has the MongoDB MCP server installed but hasn't configured the required environment variables.

**Step 5. Ask for data in ordinary language.** The mongodb-natural-language-querying skill takes a request phrased in natural language and generates a read-only find query or an aggregation pipeline. It works with two kinds of context, the collection's schema and sample documents. For example, a user with a collection of orders might ask for a count of orders per customer, and this is the skill meant to produce the matching query or pipeline.